`current_value`, the current value of a control in claude.ai Security posture, can end an attestation (a person's recorded statement about that control). On automatic and information-only controls, the attestation stops being in effect when this value changes. Some automatic controls have a further trigger: an accepted risk (`accepted_risk`) ends when the automatic check passes. These endings come in addition to clearing, changing or reaching the end date.